**What does a diff actually look like when a Claude Code mod draws one? My `@@` line disappeared.**

That is expected. When a mod's `Code` element has `format: 'diff'`, Claude Code draws line numbers in place of the `@@` line. Removed lines are shaded red and added lines green. Where a removed line and an added line are alike, the words that changed get a stronger shade.

```javascript
Code({
  format: 'diff',
  source: '@@ -1,3 +1,3 @@\n # Mods\n-A mod is a plugin.\n+A mod is a plugin that runs code.\n Read on.',
})
```

Here the words "that runs code" stand out in the green line, because the rest of it matches the red one. All of this describes the terminal pane. The VS Code extension shows the `source` as plain text, with no line numbers or diff shading.